# Decision guide: shaping a question-asking agent with the Claude Agent SDK

The AskUserQuestion HTML previews demo (TypeScript) is a one-shot branding assistant. It takes one prompt, works through color palette, typography and vibe one question at a time using the `AskUserQuestion` tool, displays options as live HTML mockups, and finishes with a final plan. The user responds by clicking a card or typing a free-text answer. Each setting behind that behavior answers a different design question.

**Should the default Claude Code instructions stay?**
- If not, set a custom `systemPrompt`. It replaces the defaults entirely, and the demo takes this route to give Claude its branding role.
- If they should stay with additions, use `systemPrompt` with `append`.

**Should Claude lean toward asking before it acts?** Use plan mode, which puts Claude in a requirements-gathering frame where it naturally raises clarifying questions.

```ts
permissionMode: "plan",
```

**Should asking be the only thing Claude can do?** Restrict the toolset to the one tool. This suits an agent like the demo, whose output is a plan. It does not suit one that must write files or run commands, since the restriction removes those actions.

```ts
tools: ["AskUserQuestion"],
```

Plan mode is a nudge, whereas the `tools` list is a restriction. The demo sets both.